**Briefing: what Zoom's embedded browser allows**

**Subject.** Zoom Apps are web applications that run inside a browser embedded in the Zoom client. Each one pairs a frontend (HTML, CSS, JavaScript and `@zoom/appssdk`) loaded inside Zoom with a backend server for OAuth, REST API calls and business logic. The points below come from the Zoom Apps architecture reference in the partner-built Zoom plugin, part of Anthropic's knowledge-work-plugins repository on GitHub.

**Engines.** Zoom does not use one engine everywhere.

| Platform | Engine | Notes |
|---|---|---|
| Windows | WebView2 (Chromium) | Modern, good DevTools |
| macOS | WKWebView (WebKit) | Safari-like behavior |
| iOS | WKWebView | Mobile viewport |
| Android | WebView | Mobile viewport |
| Some surfaces | CEF (Chromium Embedded) | Camera mode uses this |

**What is missing or restricted.** Browser extensions are not available. An app has no access to browser-level storage across different apps. Support for `window.open` is limited, and `zoomSdk.openUrl()`, a method of the `@zoom/appssdk` SDK, is the call to use instead.

**What the app has to set.** Two settings are requirements. The Content Security Policy (CSP) must allow `frame-ancestors zoom.us *.zoom.us`, which names both `zoom.us` and its subdomains. Cookies need the attributes `SameSite=None; Secure`.